Claude Platform on AWS differs from Amazon Bedrock mainly in its operator. Anthropic operates the inference stack for Claude Platform on AWS and acts as the inference data processor. Amazon Bedrock comes in two forms for Claude, `bedrock-mantle` and `bedrock-runtime`, and for both of them AWS operates the stack and AWS is the inference data processor. All three let a developer use Claude through AWS.